**How to turn on session retention in Claude Desktop on third-party (3P)**

Session retention is the feature of Claude Desktop on third-party (3P) that clears idle sessions from people's devices after a set period. Anthropic announced it in its changelog on Sep 10, 2026, as a way for admins to choose the number of days that idle sessions stay on devices before deletion.

1. **Decide which kinds of session should expire.** Chat, Cowork and Code sessions are handled separately, each with a setting of its own.

2. **Find the setting for each kind.**

| Kind of session | Setting |
|---|---|
| Chat | `chatSessionRetentionDays` |
| Cowork | `coworkSessionRetentionDays` |
| Code | `codeSessionRetentionDays` |

3. **Give each chosen setting a number of days.** Setting any one of the three is enough to start using the feature for that kind of session.

4. **Leave the others unset if those sessions should stay.** Claude Desktop on third-party (3P) keeps sessions of any kind whose setting has no value.

**Warning:** deletion under session retention is automatic and permanent. After the chosen number of days, idle sessions of the affected kind are removed from people's devices, and the files that the app stored for those sessions are deleted as well. An admin picking a value is therefore setting the lifetime of those stored files along with that of the idle sessions.